The SDK thread helper builds every request of a message thread, the beta Claude Messages API feature that keeps a conversation on the server briefly. You create it with the fields of an ordinary Messages request and send one turn at a time. It creates the thread on turn one, continues it afterward and attaches the beta header. When a thread can't be continued, it replays the full conversation. In the Python SDK the helper comes from `client.beta.messages.thread(...)`.